Setting up permissions for a Zoom bot that will send and later edit messages, a freelance developer wonders whether one permission name covers everything or whether each call needs its own check.

The Chatbot API reference in the Zoom plugin for Claude addresses this in its notes. Scopes are the named permissions an app needs for a call. The reference says: "Scope names are defined per operation and frequently use granular scope names." Its endpoint table gives methods, paths, summaries and operation IDs, with no scope column.

The instruction is to check the Zoom API Hub operation page for the exact scopes before implementation. For this bot, he opens the page for `sendChatbot` and notes its scopes, then does the same for `editChatbotMessage`. Because scopes are set operation by operation, what he finds for sending should not be assumed to apply to editing.